**Request order in the Claude API and what it means for caching**

Request order in the Claude API is fixed: tools come first, then the system prompt, then the messages. Prompt caching stores everything from the start of the request through the block marked with `cache_control`. A marker on a document inside the messages therefore caches the system prompt as well, because the system prompt comes earlier. The system prompt needs no marker of its own in that case.